**Is it OK to cache MCP skill files on disk?**

Yes, with conditions. Hosts that use the MCP Skills extension (`io.modelcontextprotocol/skills`) SHOULD cache verified skill content on demand. A disk cache MUST take one of two approaches:

- Prevent the model, its tools and other users from modifying the files, and keep the files immutable.
- Verify the cached bytes on every access.

A cache directory that the model's tools can write to rules out the first approach, so the host has to verify on every access. Note also that caching happens on demand. Hosts MUST NOT retrieve files ahead of need, including on connection, listing or approval, so the cache can't be filled in advance at those moments.